**Q: I poll my Claude Managed Agents sessions on a timer to see when something changes, because I thought there was no push option. Am I stuck with that?**

You aren't. Claude Managed Agents, the fully managed harness for running Claude as an autonomous agent, has supported webhooks since May 6, 2026. You subscribe to them, and events are delivered to you.

The webhook event types include session lifecycle events, which fit your case, and vault lifecycle events. Vaults are where Managed Agents keeps credentials for authentication, so the same mechanism covers those too.

If you reach Claude through Claude Platform on AWS, Managed Agents webhooks arrived there a little later, on May 29, 2026.